**The pull request command isn't there in a cloud session**

A data engineer named Wen is editing a pipeline script in a Claude Code cloud session. A colleague told her about a command that opens the pull request for her, but when she types it, she gets `Unknown command: /ship`.

That message is one of three signs that `/ship`, the Claude Code command that opens a pull request or merge request, isn't available in the current session. The other two are that `/ship` doesn't appear in the `/` menu, and that typing it launches `/code-review` instead.

For someone in a cloud session, as Wen is, the remedy is to change where the command runs. She goes to her local clone of the repository, starts the Claude Code CLI there with `claude`, and types `/ship` at its prompt.